**`POST /api/snapshots` and `POST /api/short-urls`**

The first Grafana endpoint builds a snapshot from dashboard JSON and returns a share key; its `expires` field is in seconds. The second takes a `path` only, with no host, and returns `uid` and `url`. The grafana-api skill in `anthropics/claude-tag-plugins` notes that short URLs are useful for sharing a dashboard with a specific time range pinned.

```
POST /api/snapshots
{"dashboard":{...},"expires":<s>,"external":bool}

POST /api/short-urls
{"path": "d/abc/my-dash?from=...&to=..."}
```